`stdio`, imported from `rmcp::transport`, is the standard input and output transport in `rmcp`, the Model Context Protocol (MCP) SDK for Rust. The MCP tutorial's Rust weather server uses it. A server on this transport must never call `println!()` or `print!()`, since writing to stdout corrupts the JSON-RPC messages.

```rust
use rmcp::transport::stdio;
```